Knitters using a pattern-adjustment assistant report two glitches: drafts that linger beside the finished instructions, and a "writing" badge that stays lit after they cancel. The app shows Claude Managed Agents live previews, the text fragments streamed during generation, but never cleans them up.

Both glitches belong to the reconcile step. When the buffered `agent.message` arrives, the client matches it by `id`, discards the accumulated preview and renders the message's content in its place. If a turn errors or is interrupted, that buffered event may never come. `span.model_request_end` still arrives, and any unreconciled preview should be closed then.

A Python sketch over parsed events, where `previews` is the app's buffer and `show_final` and `close_preview` are its own functions:

```python
if event["type"] == "agent.message":
    previews.pop(event["id"], None)
    show_final(event["id"], event["content"])
elif event["type"] == "span.model_request_end":
    for event_id in list(previews):
        close_preview(event_id)
        del previews[event_id]
```